**Reading skill and artifact activity across an organization**

When a script needs organization-wide activity for artifacts, the endpoint is GET /v1/organizations/analytics/artifacts, and the items are of type `AnalyticsArtifactActivity`. For skills, the endpoint is GET /v1/organizations/analytics/skills, with `AnalyticsSkillActivity` items. Each response is typed as a `SyncPageCursor` of those items. In the Anthropic Python SDK, the matching calls are `client.organization.analytics.artifacts.list(**params)` for artifacts and `client.organization.analytics.skills.list(**params)` for skills.

```python
# SyncPageCursor[AnalyticsArtifactActivity]
artifact_activity = client.organization.analytics.artifacts.list(**params)
# SyncPageCursor[AnalyticsSkillActivity]
skill_activity = client.organization.analytics.skills.list(**params)
```